Windows Code sessions in Claude Desktop on Claude for Government run with no operating-system-level sandbox. Claude's shell commands execute directly on the device, subject to the permission mode the user selects for the session and to the agency's own endpoint and network controls. The **Allowed network hosts** and **Allowed workspace folders** settings on the Config page do not confine what those commands can reach, read, or change.